**Q: My app calls Claude on behalf of signed-in users. How do I tie each request to the right person when using Claude for Foundation Models?**

Use user profiles. In Claude for Foundation Models, the beta Swift package for Apple's Foundation Models framework on the OS 27 betas, the work is split between your backend and the app.

Your backend creates one profile per user through the API's user profiles endpoints, `/v1/user_profiles`. It stores that profile's ID with the user and passes the ID to the app. The app then supplies the ID when it creates the model:

```swift
ClaudeLanguageModel(name: .opus5_5, auth: auth, userProfileID: profileID)
```

Here `auth` is your credential mode and `profileID` is the value your backend sent. Requests from that model are attributed to that user's profile.